**Finding out whether customers can discover your business**

An owner who wonders how findable the business is through search engines and AI assistants can have Claude assess that and supply fixes. The check works with no tool connected, though Shopify or Wix can be added optionally. In Claude's Small Business plugin, which needs a Pro, Max, Ultra, Team or Enterprise plan, the skill that does this is `seo-ai-visibility`.